**Q: If I unlink a GitHub account in Claude Code on the web, all scheduled tasks on its repos get switched off, right?**

Not all of them anymore. Claude Code 2.1.334, dated December 1, 2026, changed Claude Code on the web so that unlinking a GitHub account no longer turns off members' own scheduled tasks on that account's repositories. One exception remained: scheduled tasks run under Claude's agent identity are still turned off when the account is unlinked. Before unlinking, sort the scheduled tasks on those repositories into the two kinds. Expect the ones under Claude's agent identity to stop, and don't rely on the unlink to turn off the tasks that members own themselves.